**Q: Adspirer Search Ads: any agent included? What's its scope?**

Yes, the plugin ships with an agent called `adspirer-search-advertising-agent`. Its scope in the Adspirer Search Ads plugin for Claude has three parts. It researches paid-search opportunities and competitor ads, it plans Google and Microsoft campaigns, and it analyzes the search advertising you have connected. Changes require explicit approval, so the agent does not modify your advertising without your consent. Take care with the name, since the plugin also has a separate skill called `adspirer-search-agent`, which coordinates tasks and routes them to the focused Adspirer skills.